To tell a model that it should search before fetching an item by ID, because IDs can't be guessed, an MCP server written with the TypeScript SDK sets an `instructions` field when the server object is built. That field goes in the second constructor argument, after the object holding the name and version, in the shape `new McpServer({ name, version }, { instructions })`. Anthropic's `build-mcp-server` scaffold imports the class from `@modelcontextprotocol/sdk/server/mcp.js` and pairs it with `StreamableHTTPServerTransport` from `@modelcontextprotocol/sdk/server/streamableHttp.js`.